Task budgets and the effort parameter are complementary controls in the Claude API. A task budget, which is a beta feature with an advisory token figure, caps the total work Claude can do across an agentic loop. Effort governs how thoroughly the model reasons about each individual step. On claude-opus-5-6, both can be set together in `output_config`, as in this Python fragment, which needs the `task-budgets-2026-03-13` beta header:

```python
output_config={
    "effort": "high",
    "task_budget": {"type": "tokens", "total": 64000},
}
```